**A Claude Tag filter works after migration, but a string comparison fails**

An integration moved from the legacy Claude Enterprise reports to the beta Usage and Cost Analytics API can keep sending `products[]=claude-tag`, because that filter takes both the hyphen and the underscore form. Code that checks response rows against the old `"claude-tag"` value needs an update, though. Results from `/analytics/usage` and `/analytics/cost` identify Claude Tag usage as `product: "claude_tag"`.